Effort and thinking are two request settings that change how readily Claude Sonnet 5 uses tools. The starting point is already more agentic than Claude Sonnet 4.6: the model calls tools and runs self-verification loops more readily by default. Effort at `high` or `xhigh` shows substantially more tool usage in agentic search and coding. Turning thinking off works in the other direction, making the model less likely to reach for tools or consider a search:

```text
thinking: {type: "disabled"}
```